**500 skills: what the number covers**

The 500-skill maximum in Claude Managed Agents (beta) is measured per session. Skills are the reusable, filesystem-based resources that give agents domain expertise, and they are counted once across all of a session's agents. The cap is therefore not a per-agent quota: agents that take part in one session share a single total of 500 between them.